Which platform runs the workload matters more than which Claude model does when planning live web lookups, since all models support them. Searching from Managed Agents is listed for three platforms: Claude Models on Google Cloud (Anthropic managed), Claude Platform on AWS and the Claude API. Those three also support it in the Messages API. Both Microsoft Foundry hostings, Azure and Anthropic, and the Google-managed Google Cloud offering list the web search tool under the Messages API alone. Only the basic `web_search_20250305` version exists on the Azure-hosted and Google-managed ones.